A solo attorney wants a first look at a client's café name but has no search tools connected. The `/ip-legal:clearance` skill in the ip-legal plugin of Anthropic's claude-for-legal repository still runs, labeled honestly. With no search connector available, it tells Claude to write an exact statement beginning "No database search was run." The statement says the triage did not hit TESS, Solve Intelligence, Descrybe, CourtListener, state registries, Madrid/WIPO, or any common law or unregistered-mark sources, and that a knockout or full search across those databases is required before any conclusion about availability. Claude must not infer results from model knowledge and present them as search findings. It then proceeds with intrinsic-bar analysis and structured confusion factors, limited to marks the attorney identified or that came up in the conversation, since those checks are still useful.